A group in a Claude Enterprise organization may have members who are active yet lean on Claude only lightly. The thing to examine in that case is fit, meaning whether the group's surfaces and connectors suit its workflows. The analytics figure that exposes such light reliance is chats per active member, classed as a depth signal because it concerns how much members rely on Claude and not how many use it.